**Q: What does the results link for a finished Claude batch look like?**

For a batch that has ended, the `results_url` field follows the pattern `https://api.anthropic.com/v1/messages/batches/{batch_id}/results`. The Claude Cookbook's Message Batches API tutorial of October 8, 2024 printed this value for its example batch:

```
https://api.anthropic.com/v1/messages/batches/msgbatch_011FAkvqkL8pEskdyS3xdmNW/results
```

The field is on the `BetaMessageBatch` object that the Anthropic Python SDK returns from `client.beta.messages.batches.retrieve(batch_id)`, and it stays `None` while `processing_status` is `'in_progress'`. The tutorial's code doesn't request that URL by hand. It iterates over `client.beta.messages.batches.results(batch_id)` to read each request's result.